# Comparison: one Rust agent, attended and unattended

Suppose the same Claude Managed Agents agent (beta) runs in two settings through the Anthropic Rust SDK. In the first, a developer starts it from a terminal and watches. In the second, a scheduler starts it on weekends with no one present. Both programs stream session events over SSE and supply two developer-written functions.

| Concern | Terminal run | Weekend run |
|---|---|---|
| A tool call pauses for approval | `approve` asks the person or applies your own rule | `approve` denies |
| Allowing every paused call | Never | Never |
| A custom tool call | Your `run_custom_tool` gets the tool's name and input | The same |
| Type of the tool input | `serde_json::Value` | `serde_json::Value` |

Only the first row differs. A small wrapper around your own logic captures it. In this sketch, `someone_is_watching` and `ask_operator` are helpers that you would write:

```rust
fn approve(name: &str, input: &serde_json::Value) -> bool {
    if !someone_is_watching() {
        return false;
    }
    ask_operator(name, input)
}
```

The custom tool function can be shared by both programs. It takes the name and the input and produces the output, and `lookup_order` stands for your own tool code:

```rust
fn run_custom_tool(name: &str, input: &serde_json::Value) -> String {
    match name {
        "lookup_order" => lookup_order(input),
        _ => format!("unknown tool: {name}"),
    }
}
```

Because both signatures mention `serde_json::Value`, run `cargo add serde_json` before compiling.

A tempting shortcut for the weekend run is to return `true` from `approve` so that nothing is blocked. That is the blanket approval to avoid: an unwatched run should answer a paused call with a denial.